# Worked example: approved through a vendor, with the EFS terms closed

A company uses Claude through a vendor's coding assistant. The vendor asked it to apply to Anthropic, and the company's admin applied in the Verification Portal, Anthropic's site for applying to programs, using the vendor's link. After the decision email arrives, the application's page shows **You're approved** with **Set up organizations**.

**What the status means.** The terms for Enterprise Frontier Safeguards (EFS), a beta program, aren't open to this company. To pursue EFS, the admin clicks **Contact support**.

**What can proceed now.** The data retention exemption lets Covered Models, the models that require data retention, run under the vendor's Legacy zero data retention (Legacy ZDR). This status leaves the exemption obtainable where Legacy ZDR applies. The admin confirms that the vendor has Legacy ZDR and has completed its own steps with Anthropic, both of which the exemption depends on.

**Getting the exemption.** The admin has no terms to accept. She tells the vendor that the company is approved. Approval alone doesn't put the exemption into effect: it applies once the vendor moves the company's requests, so she asks the vendor when that move is complete.

**If the company later turns on EFS.** For requests through a vendor that supports EFS, the company holds its own bucket and key. The admin would ask the vendor how to set them up, and the vendor would connect them and switch EFS on in its product. She would add no cloud resources in the Claude Console for those requests. The approval would also extend to requests that the company sends to Anthropic itself, which are set up through the Finish setup step of the main EFS apply process.